A lab technician's assistant has Claude clean up raw sensor readings in one request and plot them in the next. The developer noticed that the cleaned file from step one was missing in step two, so the app now resends the raw data and repeats the cleanup each time.

The Claude API's code execution tool runs code in a sandboxed container on Anthropic's infrastructure, and that container can be reused across requests. Read `container.id` from the first response, store it, and pass it to the requests that follow. Files written earlier are then still there.

Reuse also keeps Python variables when the app uses programmatic tool calling, the feature in which Claude composes tool calls into a script that runs in the container. Containers persist for 30 days.